**Q: I ran a Claude Security scan on my own repo, and later a teammate spotted a real vulnerability that the scan never mentioned. Surely that's a security hole in the plugin that I should disclose?**

It isn't classed that way. The security policy of the Claude Security plugin for Claude Code puts findings that a scan produces about your code out of scope for security reports. Those findings are best-effort by design, so a vulnerability that the scan missed in your repository is considered a quality issue and not a plugin vulnerability. Security reports are meant for vulnerabilities in the plugin's own code, meaning its scripts, workflow, skills, agent definitions and hooks.